You might have a Claude Code session open and, meanwhile, install or update a mod (a plugin made of JavaScript or TypeScript event handlers) from your shell, for example a plugin named `token-chart` from a marketplace named `your-org`:

```
claude plugin install token-chart@your-org
```

To load that mod in the session you left open, go back to it and run `/reload-plugins`.